While planning a tool that compares household electricity tariffs, a solo developer lists two worries. Someone has to host containers for the Python that Claude writes, and something has to happen when one supplier's rates turn out to be missing halfway through the analysis.

Pairing the web search tool with the code execution tool in the Claude API addresses both. Code execution runs server-side, so the application has no client-side sandbox to manage. The typical flow is to search, then run code, then optionally search again if the first pass surfaced a gap. A missing tariff is the sort of gap that the optional second search is for.

```json
{
  "tools": [
    { "type": "web_search_20260209", "name": "web_search" },
    { "type": "code_execution_20260521", "name": "code_execution" }
  ]
}
```